`/commerce/deal_registrations/{dealRegKey}` is a Zoom Commerce API path that supports two methods, according to the Commerce reference in the Zoom plugin (anthropics/knowledge-work-plugins).

```
GET /commerce/deal_registrations/{dealRegKey}
PATCH /commerce/deal_registrations/{dealRegKey}
```

GET, with operation ID `getDealRegDetails`, gets the details of a deal registration by registration number. PATCH updates an existing deal registration, and its operation ID is `Updatesanexistingdealregistration`.